An author who wants mock data quickly for a new agent scenario in Anthropic's agent-sdk-workshop repository doesn't have to write every JSON file from nothing. These scenarios are called breakouts, and the existing ones already have data. Picking the breakout most similar to the new one, taking its files and tailoring them to the new scenario is the shortest path. This example borrows from `customer-support`:

```bash
cp 02-breakouts/customer-support/data/*.json 02-breakouts/my-agent/data/
```